**`claudeAiImport.automatic3pImport` (beta)**

`claudeAiImport.automatic3pImport` was added as a beta setting for third-party (3P) deployments in Claude Desktop v1.44121.1 (2026-09-02). When it was `true` and `deploymentOrganizationUuid` was set, the app copied the computer's earlier third-party sessions, those stored before an organization ID was configured, into that organization's session store. The copy ran once per device, in the background, and independently of `claudeAiImport.enabled`. A copy interrupted when the app quit resumed on the next launch.